**Q: If I simply ask Claude for a JSON dict, can I hand the reply straight to a JSON parser?**

Don't count on it. In the Claude Cookbook recipe "Prompting Claude for 'JSON mode'" (published March 3, 2024, with the notebook set to the legacy `claude-haiku-4-5`), the prompt was "Give me a JSON dict with names of famous athletes & their sports." The reply contained a good dictionary, but it opened with a line of prose: "Here is a JSON dictionary with names of famous athletes and their respective sports:". Because of that preamble, the recipe extracted the JSON with code before parsing it. For output guaranteed to match a schema on current Claude models, structured outputs (`output_config.format`) is the option to use.